When the finance agent in Anthropic's copilot-kit-ag-ui quickstart runs a web_search, a bash command or a file operation, the user can see it in the chat. Built-in tool use reaches the browser because the `@ag-ui/claude-managed-agents` adapter, which translates Claude Managed Agents activity into AG-UI, reports it as `TOOL_CALL_*` events too. In `web/src/viz/renderers.tsx`, a wildcard `useRenderTool` registration picks up each such call and displays it as a compact row that can be expanded, named `ToolActivity`.